"A run takes minutes." is the only hint of slowness in the definition of the background tool in Anthropic's async tool loop example for the Claude Messages API. The sentence sits in the description, next to a name and an input schema that requires one string, `package`. That tool is `run_tests`. The example's other custom tool, `list_packages`, gets an immediate answer and declares `"input_schema": {"type": "object", "properties": {}}` because it needs no input.

```python
{
    "name": "run_tests",
    "description": "Run the test suite of one package. A run takes minutes.",
    "input_schema": {
        "type": "object",
        "properties": {
            "package": {"type": "string", "description": "The name of the package"}
        },
        "required": ["package"],
    },
}
```